**I'm new to making slides and curious what basic text rules Claude is given. Does Anthropic's pptx skill say anything about titles, alignment and how big the type should be?**

It covers all three. The pptx skill in the anthropics/skills repository is Anthropic's set of instructions for Claude's work on PowerPoint decks, and its list of mistakes to avoid includes these text rules. A slide title should not end with a period. Body text should not be centered: paragraphs and lists are left-aligned, and only titles are centered.

On size, the skill warns against skimping on contrast. Titles need to be 36pt or larger so that they stand out from body text set at 14-16pt.